# Planning checklist: evaluating an advisor before rollout

A team wants to judge the guidance that an advisor model gives its `claude-sonnet-5` executor, the model that performs the task, by reading the advice in test runs. The Messages API advisor tool is in beta under the header `advisor-tool-2026-03-01` on the Claude API, Claude Platform on AWS and Claude Models on Google Cloud (Anthropic managed). Four decisions come first.

- **Pick an advisor whose words can be read.** Advice is visible to the application only from a plaintext advisor such as `claude-opus-4-8`, and only if the executor accepts that model. For some executors, every accepted advisor encrypts its advice.
- **Decide how many consultations a turn may have.** The default is unlimited. With an integer in `max_uses`, calls beyond that number in the turn come back as `advisor_tool_result_error` with `error_code: "max_uses_exceeded"`, and the executor goes on unadvised. A turn resumed with a resumption token (Resumable Messages, beta) is capped per request instead.
- **Choose whether to cache the advisor's transcript.** `caching` is off (`null`) by default. Passing `{"type": "ephemeral", "ttl": "5m"}`, or `"1h"` for the `ttl`, switches it on across calls within a conversation. Cache boundaries are left to the server, unlike with `cache_control` breakpoints on content blocks.
- **Plan for comparing advisors inside one conversation.** If a test swaps the advisor partway, the harness has to cope with `advisor_result` and `advisor_redacted_result` alike. The swap is a change to `tools`, which calls for reviewing the multi-turn rules first when thinking blocks are in the history.

```json
{
  "type": "advisor_20260301",
  "name": "advisor",
  "model": "claude-opus-4-8",
  "max_uses": 3,
  "caching": {"type": "ephemeral", "ttl": "5m"}
}
```